**Hook callback signature: `input_data`, `tool_use_id`, `context`**

A hook callback in the Claude Agent SDK for Python, meaning a function the Claude Code application invokes during the agent loop, is an async function with three parameters: `input_data`, `tool_use_id` and `context`. For a `PreToolUse` hook, `input_data["tool_name"]` names the tool being called and `input_data["tool_input"]` holds its arguments. With the Bash tool, the command string is read with `tool_input.get("command", "")`. Hooks work with `ClaudeSDKClient`.

```python
async def check_bash_command(input_data, tool_use_id, context):
    tool_name = input_data["tool_name"]
    tool_input = input_data["tool_input"]
    if tool_name != "Bash":
        return {}
    command = tool_input.get("command", "")
    # inspect command here
    return {}
```